**Getting the desktop app on Ubuntu or Debian**

On an Ubuntu or Debian machine, installation goes through apt or a .deb package rather than the installer downloads used on macOS and Windows. What you end up with is the Claude desktop app for Linux, giving you the graphical Code tab for Claude Code. Keep in mind that this Linux release carries beta status.